**The premium for storing a prompt prefix**

Putting tokens into the Claude API prompt cache carries a surcharge: roughly 1.25 times the cost of uncached input. At that ratio, 8,000 tokens written to the cache cost about as much as 10,000 uncached tokens. To see how many tokens a given request stored at this higher rate, a TypeScript program checks the usage field `cache_creation_input_tokens`:

```typescript
const written = response.usage.cache_creation_input_tokens;
```